**Getting Claude Code to suggest a plugin for matching projects**

Having Claude Code recommend a plugin to people whose project fits it takes two steps by two roles. The marketplace owner describes the signals that mark a matching project, placing them on the plugin's entry in the `marketplace.json` catalog. An admin then enables suggestions from that marketplace, and until that happens no user is shown them. The owner's part is the `relevance` block; the admin's part is adding the marketplace to `pluginSuggestionMarketplaces`.